Copying an ID from a classic project's URL won't give the identifier needed to tag it through the Claude Enterprise Admin API (beta). To look it up, turn on the Analytics API, add `read:analytics` to the key, and request the projects that had chat activity on a date at least a day in the past:

```
GET /v1/organizations/analytics/apps/chat/projects?date=YYYY-MM-DD
```

Projects with no chats that day are omitted. The identifier to use is the `claude_proj_` ID. For the new version of projects, the `chan_` ID in the URL works instead.